A manufacturer's developer maintains a search index over past Claude conversations. Her sync job marks an entry as gone when a logged deletion event arrives. Some entries from recurring jobs now point to sessions that no longer exist, with no event to explain it.

This gap is expected in the Compliance API. When a user deletes a scheduled task, the sessions its runs started are deleted, and the Activity Feed does not record those session deletions. The feed does not record the deletion of the task either.

The sync job therefore cannot depend on feed events for these sessions. The remote session endpoints, available only to Claude Enterprise organizations, stop returning a session once it is deleted, so she can recheck indexed sessions there. Any transcript text that the index needs must be saved beforehand, because the deleted sessions cannot be recovered through the Compliance API.